### Why Claude Desktop treats `sshHostAllowlist` as unset

An administrator may generate `sshHostAllowlist` or `disableDesktopLocalSessions` from a policy executable and then see Claude Desktop act as though neither was configured. For keys that Claude Desktop alone uses, the app looks them up without ever launching that executable. The fix is to write the keys statically, in the same MDM policy or managed settings file that points to the executable through Claude Code's `policyHelper` setting.